**Finding out which MCP tunnel release a Helm install runs**

An operator who deployed a Claude Enterprise MCP tunnel using `helm` and wants to know the current release can run one command:

```bash
helm list -n mcp-tunnel
```

Its output includes the version of the chart. That number is enough to identify the release, because Anthropic lists every release of the tunnel stack by its Helm chart version. The method applies to installs made with `helm`; Docker Compose deployments are matched by image digests instead.